**Q: What counts as a valid `path` for an `anthropic_beta_memory` resource in Anthropic's Terraform provider?**

The `path` gives the memory's location inside its memory store, for example `/projects/foo/notes.md`. It has to meet these rules:

- It starts with `/` and has 1 to 20 segments.
- No segment is empty, and no segment is `.` or `..`.
- It contains no control characters, no format characters, and neither of the line and paragraph separators U+2028 and U+2029.
- It is in Unicode Normalization Form C.
- It is at most 1,024 bytes long.

Paths are also case-sensitive, so `/projects/foo/notes.md` and `/projects/foo/Notes.md` are different paths. A value such as `/projects/../notes.md` is invalid because one of its segments is `..`.